A web-research tool lets its agent fetch arbitrary pages and run commands on what it downloads. In the home-made prototype, every worker container has the credential for claiming work in an environment variable, where any command could print it.

For Claude Managed Agents (beta) on Kubernetes, Anthropic's `cma-sandboxes` Helm chart divides things differently. The dispatcher, which polls the environment's work queue and starts a pod for each session, is the only component that holds the environment key. The sandbox pods don't hold it.

The pods are also fenced in. Each one runs under gVisor, behind the network policies that the chart installs, and has its own filesystem and resource limits. The cluster has to supply nodes that run gVisor and a network plugin that enforces NetworkPolicy before you install the chart.